# Code review: fetching page two of the Enterprise cost report

A teammate submitted a shell script that reads Get Cost Over Time (`GET /v1/organizations/analytics/cost_report`). The first call was approved as written:

```bash
curl -G https://api.anthropic.com/v1/organizations/analytics/cost_report \
    -H 'anthropic-version: 2026-10-21' \
    -H "Authorization: Bearer $ANTHROPIC_API_KEY" \
    -d 'starting_at=2026-09-01T00:00:00Z'
```

The follow-up call was not:

```bash
curl -G https://api.anthropic.com/v1/organizations/analytics/cost_report \
    -H "Authorization: Bearer $ANTHROPIC_API_KEY" \
    -d "page=$NEXT_PAGE"
```

**Blocking: the other parameters must stay the same.** When a response says `"has_more": true`, its `next_page` cursor goes into `page` with the remaining parameters unchanged. This call drops `starting_at`, so add `-d 'starting_at=2026-09-01T00:00:00Z'` back.

**Blocking: HTTP 410 is not handled.** A cursor can expire once the data behind it refreshes, and the endpoint then answers 410. The script needs to restart pagination from the first page instead of reusing the cursor.

**Minor: the version header differs between calls.** `anthropic-version` is optional on this endpoint, so leaving it out is allowed. Sending `anthropic-version: 2026-10-21` on both calls would keep the requests consistent.

**Please add a comment on credentials.** Passing the key as `Authorization: Bearer $ANTHROPIC_API_KEY` is correct. A reader should also learn that the key needs the `read:analytics` scope and that the endpoint is available to organizations on a Claude Enterprise plan.

**Question: is this a new integration?** This path is one of the legacy Claude Enterprise usage and cost reports. It is reasonable to patch a script that already depends on it, but new code should call `GET /v1/organizations/analytics/cost` in the Usage and Cost Analytics API.